"Who will be on the call from [Company]? I can research each attendee to make your prep more useful." Claude asks a seller this only when no attendees were given and no calendar match turned up. Before asking, it checks a `~~calendar` connector, if one is available, for upcoming meetings with the company, which can supply names, time and agenda. Only the company name is mandatory input; attendees may be omitted. These rules form Step 1 of call-prep, a skill in the Common Room plugin.